**Give me the big picture, please: the setup component issued our MCP tunnel's server certificate (Claude Enterprise) and it never renewed. What are the stages, start to finish?**

Work in the cluster, or on the first host if you use Docker Compose, and go through five stages in order:

1. Run setup again if its last run failed.
2. Run the renewal.
3. Run setup if the renewal log asks for it, then repeat the renewal.
4. Put the new certificate in use. On Helm, delete pods still in `Init`; on Docker Compose, copy it to any added hosts.
5. Correct whatever stopped the daily renewal or this run.

This sequence doesn't apply if you issue the certificate yourself, and it's never run on an added Docker Compose host.